**`AnthropicClient` and tracer providers are never wired together directly (C#)**

`AnthropicClient`, the Claude API client of the Anthropic C# SDK, is created without any reference to an OpenTelemetry tracer provider, since the C# SDK offers no option for passing one. Delivery of spans is decided on the provider's side. Each provider that names `com.anthropic.sdk.csharp*` in `AddSource` gets the SDK's spans. In the code below, the variable `tracerProvider` never appears in the client's construction.

```csharp
using var tracerProvider = Sdk.CreateTracerProviderBuilder()
    .AddSource("com.anthropic.sdk.csharp*")
    .AddConsoleExporter()
    .Build();

AnthropicClient client = new();
```